**Matching operations to errors from the 2026-12-09 Python SDK release**

Creating or updating a workspace gained the error `baa_confirmation_required`, while updating compliance settings gained `compliance_api_in_use`. Messages received the code `inference_geo_required`. For media, the new codes were `media_download_failed` and `media_processing_failed`, and for linked billing the new code was `linked_billing_required`. Limits on JSON values and document text got error codes as well. The Anthropic Python SDK added all of them in version 2.19.0, published on 2026-12-09.